A video-captioning company runs workers on AWS, Google Cloud and Azure. All of them call the Claude API directly, and engineers copy a static key into each cloud by hand.

Workload Identity Federation removes the copied key: each worker presents a signed JWT from its cloud's identity system and receives a short-lived Anthropic access token. The JWT source depends on the cloud:

- **AWS:** STS web identity tokens, or EKS projected service-account tokens.
- **Google Cloud:** Google-signed identity tokens from the metadata server.
- **Microsoft Entra ID:** Managed Identity through the Azure Instance Metadata Service (IMDS), and Entra Workload ID on AKS.

An organization admin opens `platform.claude.com/keys/workload-identity` in the Claude Console, selects **Connect workload**, and picks the provider's tile. This setup applies to direct Claude API calls. Calling Claude through a cloud platform's own endpoint uses that platform's credentials instead.